An AI governance counsel at a publishing house maintains the list of AI uses her team has ruled on. An editor proposes AI-generated book summaries, and nothing like that is on the list yet.

That list is the use case registry of the AI Governance plugin (`ai-governance-legal`, in anthropics/claude-for-legal). When she describes the proposal to `/ai-governance-legal:policy-monitor`, the skill runs in direct query mode and checks it against the AI policy and the registry. If the use case isn't in the registry, the output tells her to add it to the Use case registry in `~/.claude/plugins/config/claude-for-legal/ai-governance-legal/CLAUDE.md` and drafts a row in this shape:

```
| [use case] | [Approved/Conditional] | [conditions] | — |
```

The row names the use case, marks it Approved or Conditional, and lists the conditions. It is a draft for human review, because the skill does not update the registry automatically.